Henrik locked permission rules for his consultancy's Claude Code installs with `allowManagedPermissionRulesOnly`. While testing, he added a rule for a new website to his own settings and found that the sandbox's reach had grown.

Even with that key set, a developer can still add two kinds of allow rules that widen the sandbox. The first is `WebFetch(domain:...)` rules. Henrik stops these by setting `allowManagedDomainsOnly` to `true` in managed settings:

```json
{
  "allowManagedPermissionRulesOnly": true,
  "sandbox": {
    "network": {
      "allowManagedDomainsOnly": true
    }
  }
}
```

A `true` in any admin source turns this lock on. The second kind is `Edit` rules. The ones in a developer's user settings or `--settings` file can't be locked out, so Henrik has to treat them as a remaining limit of the policy.